**We wrote our own verifier for the Access Transparency log. How much warning do we get before the signing key changes, and what has to be updated?**

Anthropic gives at least 30 days of notice for a planned rotation of the transparency log (beta) signing key. The announcement, including the switch date, appears under Published key fingerprints in the Claude Platform documentation, along with what changes on that date and when to upgrade `axt-verify`.

The work depends on how your verifier trusts keys. If it pins the published fingerprints, load both the new fingerprint and its switch date before the date arrives. If it keeps a local copy of the verifier key set, it should fetch the set again upon encountering a signature with a key hash it does not hold.